**When Claude Desktop on Linux refuses its policy file**

If a Linux deployment of Claude Desktop (beta) isn't accepting its policy, check write permissions: the app rejects the policy whenever a non-root account can write to either the file or the folder that contains it. Check the location too, because Claude Code's managed settings live in a different file from the one that carries Desktop's policy keys. The Desktop policy is a JSON object in a root-owned file at `/etc/claude-desktop/managed-settings.json`.